**Q: Sunday is day 0 in every warehouse, isn't it? I was going to reuse my Postgres weekday filter in BigQuery.**

That filter would be off. The sql-queries skill in Anthropic's knowledge-work-plugins Data Analyst plugin notes that PostgreSQL returns 0 for Sunday while BigQuery returns 1 for Sunday. The syntax also changes from one dialect to the next:

```sql
-- PostgreSQL
EXTRACT(DOW FROM created_at)  -- 0=Sunday

-- BigQuery
EXTRACT(DAYOFWEEK FROM created_at)  -- 1=Sunday

-- Snowflake
DAYOFWEEK(created_at)

-- Redshift
DATE_PART('dow', created_at)
```

Moving from PostgreSQL to BigQuery therefore means changing both the keyword (`DOW` becomes `DAYOFWEEK`) and the number that the filter uses for Sunday.